Whether a Zoom Meeting SDK bot remains in a meeting after its token owner leaves depends on which token it joined with, as the partner-built Zoom plugin's bot-authentication reference (anthropics/knowledge-work-plugins) explains. A bot that stays connected, and that never needed a user to be present, is using a ZAK (Zoom Access Key) token. Immediate disconnection when the user leaves, together with a requirement that the authorizing user be in the meeting, is the behavior of the On-Behalf-Of (OBF) token.